The Claude Partner Network is the route by which firms offering consulting or systems integration appear in the Claude Marketplace. Anthropic stated on September 23, 2026 that such firms join the network in order to show up in the marketplace. There, Claude customers can find these firms and connect with them.